**Q: I'm reviewing a pull request that moves our S3 roles to a new key. What's easy to miss?**

Context: Enterprise Frontier Safeguards (beta) customer-owned storage for Claude Platform, IAM roles written by us. The change grants the new encryption key to all roles, and I'm not sure that's the whole job.

**A:** Check two things. First, the scope: every role needs to be able to use the new key apart from `media-erasure`, which is the one exception. Second, look inside the `transcripts` and `review` roles. Their write conditions name the key, so those references have to allow the new key as well, not only the key permissions. This role work comes after you delete the External Storage (the bucket's registration) and before you register and activate the bucket again.